A tool function, in a Python application built with the Claude API, is a plain Python function written by the developer. It gets executed when Claude decides that it needs extra information in order to help a user. The function itself is ordinary code: it takes parameters, does its work and returns a result. Its role as a tool comes from the fact that Claude can call it when a request needs data that Claude does not already have.